**`allowedTools` for MCP tools (Claude Agent SDK)**

`allowedTools` is the Claude Agent SDK option that auto-approves Model Context Protocol (MCP) tools; Python's `ClaudeAgentOptions` spells it `allowed_tools`. Each entry is either one full tool name or a wildcard (`*`) that covers every tool from a server, so they don't have to be listed individually. This TypeScript list allows all of `github`, only `query` from `db`, and only `send_message` from `slack`:

```typescript
allowedTools: [
  "mcp__github__*",
  "mcp__db__query",
  "mcp__slack__send_message"
]
```